**Using AWS credentials to delete a memory from the command line**

An AWS access key ID, secret access key and session token authenticate this curl command, which removes a memory through the Claude API on Amazon Bedrock. The `--user` option carries the key pair, the `x-amz-security-token` header carries the token, and `--aws-sigv4` signs the request with AWS SigV4 for the regional host `bedrock.$AWS_REGION.amazonaws.com`.

```bash
curl https://bedrock.$AWS_REGION.amazonaws.com/anthropic/v1/memory_stores/$MEMORY_STORE_ID/memories/$MEMORY_ID \
    -X DELETE \
    -H 'anthropic-version: 2026-10-21' \
    -H 'anthropic-beta: managed-agents-2026-04-01' \
    --aws-sigv4 "aws:amz:$AWS_REGION:bedrock" \
    --user "$AWS_ACCESS_KEY_ID:$AWS_SECRET_ACCESS_KEY" \
    -H "x-amz-security-token: $AWS_SESSION_TOKEN"
```

The command invokes the beta Delete a Memory endpoint.